**Q: Steps the proposal-builder skill follows to get to a price?**

A: There are three, set out in the pricing method of the proposal-builder skill in Anthropic's small-business plugin.

1. Find comparable jobs, meaning past invoices and proposals for similar work by the same owner.
2. Build the new price from the comparable and adjust for the differences, stating the arithmetic so the owner can follow it.
3. Check the result against the owner's rate card, if one exists.

The third step is conditional, since it applies only when the owner has a rate card. The method as a whole directs Claude to start from what the owner has actually charged rather than from a general estimate.